**Am I right that Anthropic's journal-entry-prep skill treats "wrong period" and "cut-off" as two separate errors? They sound alike.**

You're right, they are separate items in the skill's list of common errors in Anthropic's finance plugin. A wrong-period error is an entry posted to an incorrect or already-closed period. A cut-off error is a transaction recorded in the wrong period based on its delivery or service date. Only the cut-off definition refers to when goods were delivered or services performed, and only the wrong-period definition mentions closed periods. The same list also flags duplicate entries, where the same transaction is recorded twice, and says to check for duplicates before posting.